`mongodb-search-and-ai` is one of seven skills in MongoDB (Self-Managed MCP), a plugin listed in the Claude marketplace. It guides MongoDB users through implementing and optimizing three kinds of search solution. These are Atlas Search, which is full-text search, Vector Search, which is semantic search, and Hybrid Search.